Turning WhatsApp Business activity into reports, and taking action on that activity, is the job of one connector in the Claude marketplace. Through it Claude reaches a user's campaigns, bot settings, labels, messages, conversations and contacts, reading them or acting on them. The data lives on LetsBot, the WhatsApp Business management platform, and the integration is the LetsBot connector.